Three parts of the AWS KMS Create key wizard are left blank for a Claude Platform on AWS key: key administrators, key users and **Other AWS accounts**. Nothing is lost by skipping them, since admin control for your AWS account and the required access are both written into the policy you prepared for customer-managed encryption keys (CMEK). You put it in place at Edit key policy by overwriting the entire policy shown there.